A calculator feature asks for a bare figure ("Number only") and also needs to hand the model some extra application text. On Claude Sonnet 5.6 the safe order is that text first and the question second, both within the same user message of the Claude API request. The arrangement to avoid sends the text immediately after the question as a mid-conversation `role: "system"` message in `messages[]`. That can lead Claude Sonnet 5.6 to answer without thinking and get the calculation wrong.